A sports news site shows Claude's match recaps line by line, using its own HTTP reader. The "writing…" indicator disappears at the first event that has "stop" in its name, and now and then more content turns up afterward.

The reader is mistaking the end of one content block for the end of the message. A raw Messages API stream follows this order:

1. One `message_start` event.
2. Potentially multiple content blocks. Each opens with `content_block_start`, can carry multiple `content_block_delta` events, and closes with `content_block_stop`.
3. One or more `message_delta` events, which report top-level changes to the final `Message` object.
4. One `message_stop` event.

Because another block can follow a `content_block_stop`, the site should hide its indicator on `message_stop`. `ping` events might also appear throughout the response.